**Three kinds of memory for a multi-day port**

Rewriting a parking-meter reporting service takes Claude many sessions. The developer has been pasting a hand-written summary into each new session, mixing pass/fail results, loose observations and a list of what changed. Keeping it accurate has become a chore.

Anthropic's prompting guidance for current Claude models, including Claude 4.6 and later models and Claude Haiku 4.5, splits agent state by kind:

- **Structured data** such as test results or task status goes in JSON or another structured format, which makes schema requirements explicit to Claude.
- **General progress and context** go in freeform text notes.
- **History** goes in git, which logs what has been done and supplies checkpoints that can be restored.

The developer's prompt now reads:

```text
Record test results in tests.json. Keep freeform progress notes in progress.txt.
Commit completed work to git.
```